**A note to a new teammate: four checks before you add server-side fallback**

Welcome aboard. You'll be asked to add server-side fallback to some of our Claude services. With it, the API takes a request that a safety classifier declined and runs it again on another model, so we write no retry code. It's in beta and limited in reach, so confirm these things first.

Start with the API. Only the Messages API has the feature. A service built on Managed Agents can't use it and has to handle the refused turn itself.

Then look at the platform. There are two, both at beta status: the Claude API and Claude Models on Google Cloud (Anthropic managed).

Third, find the model on the list of ten. By family:

- Fable: Claude Fable 5.2, Claude Fable 5.1, Claude Fable 5
- Mythos: Claude Mythos 5.2, Claude Mythos 5.1
- Opus: Claude Opus 5.6, Claude Opus 5.5, Claude Opus 5
- Sonnet: Claude Sonnet 5.6, Claude Sonnet 5.5

If the model or platform is missing, use client-side fallback, where the SDK does the retry.

Last, send the beta header with each request. Beta headers are how Anthropic opens experimental features and new model capabilities before they enter the standard API. Either `server-side-fallback-2026-07-01` or `server-side-fallback-2026-06-01` works here. In Python:

```python
client = anthropic.Anthropic()

response = client.beta.messages.create(
    model="claude-sonnet-5-6",
    max_tokens=1024,
    fallbacks="default",
    messages=[{"role": "user", "content": "How do I prevent buffer overflows in C?"}],
    betas=["server-side-fallback-2026-07-01"],
)
print(response.model)
```

The value `"default"` picks the model that Anthropic recommends for the refusal's category. A category with no recommendation stays refused.